Every Monday, a film blog's editor gathers weekend box office figures from several sites, types them into a spreadsheet and works out week-over-week drops. The blog's developer wants readers to ask for such comparisons themselves.

These questions need both current information and nontrivial computation over it, much like "compare this quarter's earnings across the top five cloud providers." On Claude Platform the fit is web search paired with code execution. Claude searches for the data, then writes Python to process, tabulate or visualize it.

```json
{
  "tools": [
    { "type": "web_search_20260209", "name": "web_search" },
    { "type": "code_execution_20260521", "name": "code_execution" }
  ]
}
```

The usual flow is search, then run code, then optionally search again if the first pass surfaced a gap, such as one film's missing figure.